Moving a Claude conversation from one platform to another doesn't by itself break its thinking blocks, since the encrypted `signature` on each block is usable across platforms. Moving it between accounts can: for some models, only the originating account or one linked to it can use the blocks. Earlier context matters too on certain models, where a block is tied to the preceding messages, tools, and system prompt. Those are the models with preserved thinking.